The Financial Overview in the cim-builder skill's outline for a Confidential Information Memorandum (Investment Banking plugin, anthropics/financial-services) contains a historical income statement for 3-5 years, revenue analysis by segment, geography and customer type, an EBITDA bridge and margin analysis, a balance sheet overview, a cash flow summary, capital expenditure history and working capital analysis. The management forecast or budget appears there if it is included. The Appendix then holds detailed financial statements, an anonymized customer list, a product catalog and management bios.